**Installation settings that stop a plugin from joining a Claude Tag Bundle**

Three questions about settings affect whether a plugin can be added. Does any group of members have its own installation setting for it? Did an administrator set the plugin to `not_available`? With no organization-wide setting in place, did an administrator set its marketplace's default to `not_available`? A plugin that displays that value only for lack of a choice isn't blocked by it. A yes to any question makes the Claude Tag API (beta, Claude Enterprise only) answer `400` with `plugin_not_available`.